**Q: If I want more than the basic 25 charts from the initiating-coverage skill, what extras can I pick from?**

A: The Task 4 chart index offers 10 optional charts, each tagged `[OPTIONAL]`. In this skill, which ships in the equity-research plugin of Anthropic's financial-services repository, they are:

- chart_19: customer acquisition trends
- chart_20: unit economics evolution
- chart_21: product roadmap timeline
- chart_22: geographic expansion map
- chart_23: R&D investment trends
- chart_24: sales and marketing efficiency
- chart_25: working capital trends
- chart_26: debt maturity schedule
- chart_27: ownership structure
- chart_35: analyst price target distribution

Adding 1 to 10 of them on top of the 25 required charts gives a total of 26 to 35. The skill presents them as a way to reach greater visual density in the final report.